**Q: This round I'm only changing `effort`, no prompt edits. Anything to check before launching the whole eval?**

Run one case first. When a hill-climbing round on a Claude-powered app changes a config-surface lever rather than prompt content, probe it before the full pass. A config-surface lever is anything validated server-side at create or call time, such as a model parameter, a tool config or `effort`.

Confirm on that single case that the lever is accepted and, where the response exposes it, echoed back. A loud validation error here is the cheap outcome. The expensive one is a runner that degrades the config error into retries or scored zeros and runs the full set anyway.